**Design note: what stays in a limited sandbox and what leaves**

*Scope.* This note covers a Claude Managed Agents deployment (beta, header `managed-agents-2026-04-01`) whose cloud sandboxes use `limited` networking and list `api.anthropic.com` as an allowed host. Under that setup the Claude API rejects some calls that sandbox code makes, and moving them out of the sandbox is how they are kept working. The note records where three components will run.

*Self-hosted worker: leaves.* The prototype started a self-hosted worker inside the cloud sandbox. Running one there is among the cases that the limited-sandbox restrictions affect, so the design no longer places it in the sandbox.

*Mounted memory store: stays.* The agent works with a memory store mounted in its sandbox. Nothing needs to change here, because the restrictions on memory stores concern only Claude API calls, and mounted stores keep functioning.

*Memory store management by API: leaves.* A helper script changed memory stores through the Claude API from within the sandbox. That path is affected. Deleting a store, for instance, fails whether the key comes from the organization running the session or from a different Claude organization. The helper's calls will be made outside the sandbox.

*Schedule.* Many restricted calls are still accepted before December 14, 2026, and the relocation is planned to finish ahead of that date. The team will not treat a currently successful call as cleared, since some errors reach sandboxes in stages. During the transition, a 400, 403, or 404 error from a sandbox call to the Claude API will be checked against the restrictions, as those are the statuses restricted calls return.